`GET /v1/organizations/analytics/cost` is the cost endpoint of the Usage and Cost Analytics API, available to organizations on a Claude Enterprise plan. Passing `claude_tag_user_id` in its `group_by[]` parameter returns Claude Tag spend per Slack user:

```
group_by[]=claude_tag_user_id
```

Because the endpoint is in beta, each request has to include this header, on every call and not only the first:

```
anthropic-beta: analytics-usage-cost-2026-08-24
```